Priya maintains a documentation site and wants her CI pipeline to hand a custom task to an AI coding agent as one step among her existing build steps. No ready-made bot matches her workflow, so she needs a building block she can shape herself.

The Claude Code Base Action serves that purpose. It is a GitHub Action, referenced as `anthropics/claude-code-base-action` and documented in `base-action/README.md` of the anthropics/claude-code-action repository. It runs Claude Code inside GitHub Actions workflows, which lets a developer build any custom workflow on top of Claude Code. Priya adds it as a step and supplies her own prompt and credentials:

```yaml
- name: Run Claude Code with direct prompt
  uses: anthropics/claude-code-base-action@beta
  with:
    prompt: "Your prompt here"
    claude_args: '--allowedTools "Bash(git:*),Read,Glob,Grep"'
    anthropic_api_key: ${{ secrets.ANTHROPIC_API_KEY }}
```